**I'm writing a pre-send validator for tab reports. What should it check, and is a passing block safe?**

For a `browser_state` block, the tab report in Claude's browser use tool (`browser_toolset_20260801`), mirror the limits the API enforces. Count the entries: no more than 100 tabs and no more than 200 state changes in one block. Then inspect every `tab_id`, `title`, and `url`. Each can be up to 4,096 characters and can't contain newlines, any other control character, or Unicode line or paragraph separators. A `tab_id` also can't be empty.

Passing says nothing about safety. These limits are a minimum, not a defense. Titles and URLs come from the page and render into text Claude reads, so a short, single-line value can still carry a prompt injection.